`fallback_ran` in the Python snippet below tells whether a fallback model ran under the Claude API's beta server-side refusal fallbacks. It inspects `response.usage.iterations` instead of counting `fallback` content blocks, since sticky turns carry no such block.

```python
fallback_ran = any(
    entry.type == "fallback_message" for entry in response.usage.iterations or []
)
if fallback_ran and response.stop_reason != "refusal":
    print(f"Served by {response.model}")
```

The second condition matters because the fallback model, for example `claude-opus-4-8` behind `claude-fable-5-2`, can refuse as well.